**Parameters of the `view` command**

The `view` command of Claude's text editor tool (`str_replace_based_edit_tool`, Claude Messages API) takes three parameters. `command` must be the string `view`. `path` points to the file or directory that Claude wants to examine. `view_range` is optional and narrows a file read to a range of lines. With these, Claude can read an entire file, read selected lines of it, or list what a directory contains.

```json
{"command": "view", "path": "app.py", "view_range": [1, 40]}
```

The range has an effect on files only and does not apply to directories.